**Tweaks that an eval cannot detect**

Before spending a full eval pass on an edit to a Claude-powered app, consider the largest gain it could produce. If even that best outcome is indistinguishable from noise, luck mostly decides whether the edit stays or is rolled back. Repeating this over many hill-climbing rounds consumes complete passes with no knowledge gained. These are "changes too small to see": their best case falls inside the eval's noise floor.